**Our app is free, and users never type a prompt. Claude just writes summaries in the background. That makes our AWS account internal use, right?**

No, that is **Customer use**. When Anthropic's Verification Portal asks what a linked AWS account or Google Cloud project is used for, **Customer use** means a product or service that people outside your business use. The label applies even if the product is free, and even if your end users can't prompt the model.

Your app's users are outside your business, so neither the price nor the missing prompt box changes the answer. **Internal use** is for assistants, coding help, or data analysis for you or your own team.